# Troubleshooting: Quiet Changes After Moving the Anthropic Python SDK from 0.x to v1

Many v1 breakages raise an error. The cases below do not, which makes them easy to overlook.

**Symptom: traces of Claude API calls vanished, or HTTP mocks stopped matching.**
The SDK now sends requests through `httpx2`, a fork of `httpx`. Anything that patches the old package, including `vcrpy`, `respx`, `pytest-httpx`, Sentry's `httpx` integration and OpenTelemetry's `HTTPXClientInstrumentor`, may stop seeing those requests without complaint. Call `httpx2.alias_httpx()` ahead of every `httpx` import; for an application, that means the first lines of the entry point. If `httpx` was already imported, the call raises a `RuntimeError`.

**Symptom: the same problem under pytest.**
The alias must be in place before `respx` or `pytest-httpx` and your test modules are imported. Create `tests/_alias_httpx.py` and register it as an early plugin:

```python
import httpx2

httpx2.alias_httpx()
```

```toml
[tool.pytest.ini_options]
addopts = "-p tests._alias_httpx"
pythonpath = ["."]
```

The TOML block belongs in `pyproject.toml`.

**Symptom: the type checker rejects a batch key, but the code runs.**
`temperature`, `top_p`, `top_k` and `output_format` were removed from the per-request `params` of `messages.batches.create()`. Only static checking notices, because at runtime the SDK passes the key along.

**Symptom: a familiar `DeprecationWarning` disappeared.**
This is expected. `beta.messages.parse()`, `beta.messages.stream()` and `beta.messages.tool_runner()` warned in 0.x when `output_format=` received a class. They accept nothing but a class there in v1, so the warning was dropped.